**Q: To rotate the encryption key on our `anthropic_beta_workspace`, I assume we create a new key configuration and point `external_key_id` at it?**

No, that route is closed. In the Anthropic Terraform provider, `external_key_id` on `anthropic_beta_workspace` is write-once: after a key is attached to a workspace, it cannot be detached or replaced. To rotate key material, rotate the underlying key on your cloud KMS, and `external_key_id` stays the same.

For background, the argument holds the ID of a customer-managed encryption key (CMEK) configuration, which you create with the External Keys API. When it is set, data stored for the workspace is encrypted with the referenced key. Setting it requires CMEK to be enabled for your organization.